The /upgrade page offers Owners and Primary Owners of a monthly Claude Team plan a way to move to annual billing. The button on that page is labeled "Switch to Annual plan." It is an alternative to the Billing settings, where a similarly named "Switch to Annual" button starts the same change from a monthly to an annual Team plan.